The authentication token passed to an Anthropic SDK client while it is being built is the only credential that client sends. This matters for Linked billing, a Claude Platform OAuth feature in beta, where each customer has an OAuth access token able to bill that customer alone. A client constructed with the token keeps sending just the token even when `ANTHROPIC_API_KEY` is set in the same process. SDK clients that read the token from `ANTHROPIC_AUTH_TOKEN` behave differently and send the key in its place.